**Q: When I pass `--src buddy` to `install_apps.py`, where does it actually look for the files?**

In the m5-onboard skill of the cwc-makers plugin, `install_apps.py` pushes a directory of `.py` files onto an M5Stack device, and `--src buddy` is shorthand for the Claude Buddy app bundle. It resolves in this order:

1. `$M5_BUDDY_DIR`, if that environment variable is set. This explicit override always wins.
2. The `buddy/device/` directory inside the repo clone.
3. `~/Downloads/m5stack/buddy/device`.
4. `~/Desktop/m5stack/buddy/device`.

Most installs resolve at step 2, using the copy in the local clone of moremas/build-with-claude. If an unexpected bundle gets installed, check whether `M5_BUDDY_DIR` is set, since it takes priority over the clone.